Six cookbooks show developers how to build LLM applications with Anthropic and the LlamaIndex data framework together: `Basic_RAG_With_LlamaIndex.ipynb`, `Router_Query_Engine.ipynb`, `SubQuestion_Query_Engine`, `ReAct_Agent.ipynb`, `Multi_Document_Agents.ipynb` and `Multi_Modal.ipynb`. Their topics run from basic RAG pipelines through routing, sub-questions and agents to multi-modal applications. All six are listed in the `third_party/LlamaIndex` folder of the GitHub repository `anthropics/claude-cookbooks`, under the heading "LlamaIndex <> Claude Cookbooks".